A maintenance coordinator named Tomasz spends his days on repair work and inspection visits across many buildings. A colleague mentions that their PropertyMe account could be connected to Claude, and Tomasz asks a practical question: would the connection reach the records he works with, or only the list of buildings?

The listing for the PropertyMe plugin in the Claude marketplace answers this by naming the kinds of data involved: "Connected data includes properties, jobs, tasks, inspections, contacts and more." Jobs and inspections, the two categories closest to Tomasz's work, are both named, alongside properties, tasks and contacts. The words "and more" show that these five categories are not the complete set, although the listing does not name the others. The plugin is marked Anthropic verified, and its listing is at https://claude.com/marketplace/plugins/propertyme.